**Worked Example: Rewriting a Short Story Prompt for Claude**

The starting prompt is one sentence:

```
Write a short story about a character who discovers a hidden talent.
```

Claude can take this almost anywhere. The story might come back at 200 words or at 2,000, with one character or five, built around any sort of talent discovery. The rewrites below add detail in two different ways and then merge them.

**Revision 1: describe the result.** Output quality guidelines list the qualities that the finished story should have.

```
Guidelines:
1. Keep the story under 1,000 words
2. Include a clear action that reveals the character's talent
3. Feature at least one supporting character
```

Length now has a ceiling, the cast has a minimum, and the plot has a required moment.

**Revision 2: describe the route.** Process steps tell Claude what to do before it starts writing.

```
Follow these steps:
1. Brainstorm three talents that would create dramatic tension
2. Pick the most interesting talent
3. Outline a pivotal scene that reveals the talent
4. Brainstorm supporting character types that could increase the impact
```

Here Claude generates options, selects one and plans a scene instead of jumping straight to the story.

**Revision 3: use both.** Placing the four steps and the three guidelines under the original sentence follows a pattern common in professional prompting. The guidelines control the format and content of the output, while the steps have Claude think the problem through thoroughly before responding. Together they give consistent results along with confidence that Claude considered all the important factors.